**Decision guide: PocketSmith Complete Access or the read-only version**

PocketSmith, the personal finance software, offers its Claude connector in two versions. PocketSmith Complete Access gives Claude full secure access to your PocketSmith data. A read-only version is also available, meant for people who don't want Claude ever to modify their data. The choice turns on whether you want Claude to make changes.

*Choose PocketSmith Complete Access if you want help keeping records tidy.* PocketSmith's listing in the Claude marketplace names four upkeep tasks for this connector: categorizing transactions, creating new category rules, managing files and syncing bank feeds.

*Look at what Complete Access can change before you decide.* Its tool list has paired create and delete tools for six kinds of record:

- Accounts: `create_account`, `delete_account`
- Attachments: `create_attachment`, `delete_attachment`
- Categories: `create_category`, `delete_category`
- Events: `create_event`, `delete_event`
- Institutions: `create_institution`, `delete_institution`
- Transactions: `create_transaction`, `delete_transaction`

Three further tools also modify data: `create_category_rule`, `assign_transaction_attachment` and `delete_forecast_cache`.

*Choose the read-only version if no change is acceptable.* Someone who wants Claude never to add, alter or delete anything in PocketSmith is the person that version is offered for.

*Remember that granting access is reversible.* Claude connects to PocketSmith via OAuth. You sign in with PocketSmith when you connect Complete Access, and you can revoke that access at any time.